**Do I need a paid plan to use projects in Claude?**

*I just signed up for a free Claude account and assumed projects were a paid extra. Is it worth even looking for them?*

You can use them now. Projects are available to all Claude users, including people on free accounts. A project is a space for related chats that draw on the same uploaded knowledge and the same instructions. The limit that applies to a free account is the count: free users can create a maximum of five projects. To start one, open claude.ai/projects and click "+ New Project" in the upper right corner.